**`memories.delete()` in Claude Managed Agents**

`client.beta.memory_stores.memories.delete()` is the Python SDK method that removes a memory from a Claude Managed Agents memory store. These stores, in beta, hold information that an agent carries across sessions. The method takes the memory's ID first and the containing store's ID as the keyword argument `memory_store_id`. Deleting the memory does not delete its versions, the immutable records of its past changes.

```python
# mem is the memory to remove, store is its memory store
client.beta.memory_stores.memories.delete(
    mem.id,
    memory_store_id=store.id,
)
```